### Getting the data behind Claude Code's `/context` grid from TypeScript

In an interactive session, Claude Code's `/context` command draws a usage grid from token counts and display values such as `color` and `gridRows`. An application built on `@anthropic-ai/claude-agent-sdk`, the TypeScript Agent SDK, can receive that same payload by calling `getContextUsage()` with the default `detail` setting. The type of the value that comes back is named `SDKControlGetContextUsageResponse`.

```typescript
// q is the Query object that query() returned
const usage = await q.getContextUsage();
for (const row of usage.categories) {
  console.log(row.name, row.tokens, row.color);
}
```